**Q: When a chat carries on in a cloud Cowork session, I'd expect the Claude Compliance API transcript to at least flag that a file or big paste was included. Can I rely on that?**

No. When a chat in the unified Claude experience continues in a remote session (`product_surface` of `cowork_remote`), the user messages in that session omit attached files and long pasted text, and they usually give no indication that these exist. A session transcript with no mention of attachments doesn't show that there were none.

Look at the chat record instead: the Compliance API chat endpoints list them in the chat's `files` field. Keep both the chat and the session, since either can hold content missing from the other. The session endpoints are for Claude Enterprise organizations only, with some product coverage in beta.